**Q: I run databases for a living. How does Capitec stop Claude from changing data or firing off a ruinously heavy query?**

Capitec uses two controls, as described in Anthropic's Claude case study on the South African bank. The first is separation: at the time of the case study, no model could reach a system that writes data. Claude queries read replicas instead, which are the copies on the read side of the bank's split between writing and reading systems. The second is a proxy that Capitec built and open-sourced. Every query passes through it, and the proxy estimates the query's cost and rejects anything too expensive.